Server-to-Server OAuth is the Zoom Marketplace app type for backend automation without user authorization. It requires no user interaction, and it accesses the data of the developer's own account. An app of this type can also include webhooks and WebSockets. The App Types reference in the partner-built Zoom plugin for Claude describes it as best for automation, reporting and integrations.